A wildlife-survey team plans to hand Claude a season of camera-trap metadata and have it split the counting across eight parallel workers. Their developer asks how large a job the sandbox can hold.

For the Claude API's code execution tool, the container in which Claude runs Bash commands and edits files has fixed resource limits:

- Memory: 5 GiB of RAM
- Disk space: 5 GiB of workspace storage
- CPU: 1 CPU

Eight workers would all share that one CPU, so the plan doesn't gain eight processors. The input data, temporary files and finished output have to fit in the 5 GiB workspace, and whatever a script loads at once has to fit in 5 GiB of RAM. The developer can prompt Claude to read the metadata in chunks and keep running totals. Time is limited too: a tool call that runs past the maximum execution time returns `execution_time_exceeded`.